A new product manager wants to build her own ticket searches in Jira Cloud and asks which properties she can filter on. Searches are written in JQL, Jira's query language, where each condition begins with a clause.

The JQL reference in the jira-api skill of claude-tag-plugins lists these clauses: `project`, `issuetype`, `status`, `statusCategory`, `priority`, `resolution`, `assignee`, `reporter`, `creator`, `labels`, `component`, `fixVersion`, `affectedVersion`, `sprint`, `epic` (or `"Epic Link"`), `parent`, `summary`, `description`, `comment`, `text`, `created`, `updated`, `resolved`, `due`, `lastViewed`, `key`, `id`, `watchers` and `votes`. Of these, `text` is the full-text clause.

To find checkout tickets in one project, with `PROJ` standing in for the real project key, she could write:

```
project = PROJ AND text ~ "checkout"
```

Through the API, the query goes to `/rest/api/3/search/jql`, which requires at least one filter clause.